**Decision guide: does an MCP server need changes for SEP-2260?**

SEP-2260 is a Final proposal for the Model Context Protocol (MCP), created on 2026-02-16. It requires `roots/list`, `sampling/createMessage` and `elicitation/create` requests, which a server sends to a client, to be associated with an originating client request. `ping` is excepted. Find every place where the server sends one of these requests, then sort each one.

**Leave the code alone when the request is sent:**

- only within a tool handler,
- only within a resource or prompt handler, or
- synchronously as part of processing a client request.

**Build an alternative design when the request is:**

- initiated on a standalone HTTP GET stream,
- sent independently of client operations, or
- invoked from a background task.

**Treat startup requests as their own case.** A server may send an unsolicited request immediately after initialization, typically a URL elicitation. The proposal encourages such servers to make the request lazily. The server waits for a client-to-server request that needs the information, and asks within the scope of that request.

Most servers were expected to land in the first group. The proposal anticipated minimal to no impact on existing implementations, for two reasons. Sampling (asking for LLM assistance) and elicitation (asking for more user input) remain fully supported during tool execution, resource reading and prompt handling. Research on GitHub also found just one implementation of the standalone pattern, and the SEP's author owned it.

SEP-2260 preserves the design as it was accepted. For protocol changes made after it was finalized, the current MCP specification and its changelog are authoritative.